The prompt cache of a Claude API agent is invalidated mid-session by editing the system prompt, by switching models, or by adding or removing tools. A long run therefore keeps those three things unchanged. Each has a workaround: a `{"role": "system", ...}` message appended to `messages[]` on supporting models for new instructions, a subagent for a sub-task on a cheaper model, and tool search for dynamic tool discovery.